**Kubernetes Secrets for the Agent Proxy pod**

The pod for Claude Code's self-hosted Agent Proxy (public beta) uses three separate Kubernetes Secrets: one holds the Agent Proxy key, one the interception certificate authority (CA), and one the TLS files. Keeping them apart lets you replace any one without reading the other two. The proxy's user is the one who reads them, either through each Secret's file mode or through the pod's group. That group must not be shared with any other workload, nor with any other container in the pod.